Players of a text adventure can fix a typo in their last command and replay the scene. The C# code makes a modified copy of the stored message with new text, and that copy stopped compiling after the `Anthropic` package went from v12 to v13.

In v12 of the Claude C# SDK, `MessageParam` was a class whose `Role` and `Content` you set. In v13, which uses API version `2026-10-21`, it is a union of `UserMessageParam`, `AssistantMessageParam`, and `SystemMessageParam`. The union lets you read `Role` and `Content` but not set them, so the `with` expression moves to the role's class:

```csharp
var command = new UserMessageParam("Opne the door");
var corrected = command with { Content = "Open the door" };
```

When the game holds only the union, it gets the role's class through `TryPickUser`, `TryPickAssistant`, `TryPickSystem`, `Switch`, or `Match`. The edited message converts back to the union implicitly.